The maintainer of a company's internal plugin catalog gets a message: the release-notes plugin has vanished from Claude Desktop, though the catalog is pinned to a commit that nobody touched. That plugin's folder is a git submodule.

Plugin catalogs are marketplaces, configured with `allowedPluginMarketplaces`, and their handling changed in Claude Desktop v18.19841.1 (2026-12-01). For git repositories, the app began putting a copy of each symbolic link's target in the link's place. It also fetched each such marketplace again after the update, even at a pinned commit, so pinning did not shield the catalog from the change.

A plugin is left out when its folder or manifest is a submodule, or a link that the app cannot copy. The maintainer restores the plugin in two steps: replace the submodule or link with real files in the repository, then update the pin.